**My compaction handler treats `end_turn` as success, like a normal reply. What about `refusal`?**

Neither value gives you a summary. With on-demand compaction on the Claude API (beta `compact-2026-09-04`), a response holding the summary block has `stop_reason` `"compaction"`. Seeing `"end_turn"` means the summarization call produced no text. Seeing `"refusal"` means the request was declined, since summarization is subject to the same safeguards as your other requests, and `stop_details` names the policy category responsible.

Both arrive as a 200 response with empty `content`, and both call for the same handling: keep the history you have and continue the conversation without a summary. You can try compacting again later.